**Reading your own Linear inbox**

An agent that needs to see what is waiting in a user's Linear inbox can get it through Linear's GraphQL API. For an issue notification, the available fields are `actor`, `comment`, `issue`, `snoozedUntilAt`, `readAt` and `type`, all defined on a type named `IssueNotification`. The query that returns the inbox is `notifications(filter, first)`, according to the `linear-api` skill's reference in Anthropic's claude-tag-plugins repository, and the inbox it returns belongs to the authenticated caller.